**Short-answer exercises: agents migrating to Claude Sonnet 5.6**

Each exercise concerns an agent built on the Messages API.

**1. An agent on Claude Sonnet 5 forces tool calls, runs batches, uses an advisor, and reloads stored conversations. Which model-specific steps apply?**
Use `auto` and strict tools instead of forced tool use. Limit batch requests to 128,000 output tokens. Replace the advisor if Claude Sonnet 5.6 rejects it, and expect encrypted advice. Replay stored conversations through the account that produced them.

**2. How does the list differ for Claude Sonnet 5.5?**
The advisor and batch steps remain. Heavy traffic on the Claude API moves gradually, and steps that change the system prompt or tools go into new conversations.

**3. An agent returns thinking blocks to Claude Sonnet 5.6 and wants to drop a tool halfway through. What should it do?**
It leaves earlier turns, the system prompt, and the tools unchanged, and it removes the tool with a `tool_removal` block.

**4. A conversation starts on one model and continues on Claude Sonnet 5.6. What does the request carry?**
It carries the full history. If the agent also clears tool results, that behavior needs testing.

**5. Which starting model has steps for the text editor tool, the code execution tool, and the context window stop reason?**
Only Claude Sonnet 4 has them. Its code updates both tools and handles that stop reason.

**6. Does a Claude Sonnet 5.5 agent on an earlier computer use tool version need a change?**
Yes. The move to the computer use toolset applies to every starting model.